The launch of Claude in Microsoft Foundry took place on November 18, 2025. It made Claude models available to Azure customers, with billing handled through Azure and authentication through OAuth. Access covered the full Messages API. The capabilities named at launch were extended thinking, prompt caching in both the 5-minute and 1-hour durations, PDF support, the Files API, Agent Skills, and tool use.